Checking only the status of a Claude Managed Agents session will not turn up an error value, because the status set is limited to `rescheduling`, `running`, `idle` and `terminated`. Errors surface somewhere else, in the stream of events that the session produces. To detect them, a developer watches that stream for events named `session.error`.